How top performers answer a common objection, and why their answer succeeds, is one of three kinds of language that Tribe AI's Brand Voice plugin for Claude Cowork captures in brand guidelines. The other two are engaging questions, each with its typical outcome, and top phrases, each with its context and an analysis of its effect. Entries are ordered by effectiveness where conversation analysis exists, and the plugin's guideline template heads this material "Language That Works".